Choosing between Claude Models on Google Cloud (Google managed) and Claude Models on Google Cloud (Anthropic managed) doesn't decide whether tool parameters can stream unbuffered, since both support that through the Messages API. A latency-sensitive application on either one can start receiving a long document or code parameter sooner by turning on fine-grained tool streaming for its user-defined tools.